**The Bash tool in Claude Code**

`Bash` is the built-in Claude Code tool that lets Claude run shell commands, such as builds, tests, and `git` commands. Separate commands don't share a shell process, which limits the state that can carry from one call to the next. Two things can persist: Claude's working directory, under certain conditions, and the setup captured from your shell startup file (`~/.zshrc` or `~/.bashrc`). A variable that one command sets with `export` does not reach the following command.